# Runbook: cutting off Claude Tag's federated access to a system

Use this procedure when Claude Tag should stop reaching a system that was connected through Federated agent access, the feature in which Claude's agent identity authenticates with short-lived signed tokens.

**Where to work.** Federated connections are managed on the **Federated agent access** page, listed under **Claude Tag** in the admin settings sidebar (`claude.ai/admin-settings/claude-tag/federated-cloud-access`). Making a connection to a gateway, cloud role or authorization server requires an organization Owner or an admin with full Claude Tag management permission, so line up one of them if the system will be reconnected later.

**Action.** Remove the connection in the console.

**When Claude stops.** A removed gateway is dropped at once. A removed cloud role or authorization server is dropped within about a minute.

**What outlives the removal.** Credentials that were already issued last for their own lifetimes:

| Credential | Remaining life |
| :- | :- |
| Identity token | 10 minutes from when it was issued |
| Exchanged AWS credentials | 1 hour, the role session length |
| Exchanged Google Cloud credential | Whatever period Google Cloud issued it for |
| Access token from your authorization server | The `expires_in` value your server returned |

These lifetimes determine when the cutoff is complete. For an authorization server, the figure is the `expires_in` that your own server chose to return.

**What you do not need to do.** There is no stored key of yours to rotate afterwards. Anthropic keeps no long-lived credential for your systems, and each call is authenticated by a short-lived signed token. The signing keys are Anthropic's, and Anthropic rotates them itself.